An IT lead at a logistics company on a Claude Enterprise plan wants dispatchers to reach Claude on their iPhones only through Claude for Intune, which the company has already set up, and not through the regular apps.

The Mobile app restriction setting, available on Team and Enterprise plans, offers three options for work accounts:

- **No restriction:** Claude for iOS, Claude for Android, Claude for Intune, and Claude in mobile browsers all work.
- **Block unmanaged apps:** Claude for iOS, Claude for Android, and Claude in mobile browsers are blocked, while Claude for Intune works.
- **Block all mobile apps:** all four are blocked.

Block unmanaged apps matches his goal. Dispatchers who use Claude Duet on a phone lose that too, since Claude Duet's mobile apps are treated like Claude for iOS and Android and both block options cover them. Claude for Intune itself is available for iOS on Enterprise plans.